# Glossary: refusal fallback terms on the Claude API

**Refusal.** A response whose `stop_reason` is `"refusal"`, meaning that Claude declined for safety reasons.

**Server-side fallback.** An opt-in beta feature, recommended by default in `claude-fable-5-2` code. When the model declines on policy grounds, the API re-runs the same request on a fallback model inside the same call. The `fallbacks` parameter switches it on, and a refused request sent without it simply stops.

**Array form.** A `fallbacks` value that lists models, such as `[{"model": "claude-opus-4-8"}]`. It works with either of two betas: `server-side-fallback-2026-06-01` or `server-side-fallback-2026-07-01`.

```python
response = client.beta.messages.create(
    model="claude-fable-5-2",
    max_tokens=16000,
    betas=["server-side-fallback-2026-07-01"],
    fallbacks=[{"model": "claude-opus-4-8"}],
    messages=[{"role": "user", "content": "..."}],
)
```

**Scalar form.** The single value `"default"` in place of a list. Only `server-side-fallback-2026-07-01` enables it, so the June beta is not enough.

**Chain refusal.** The outcome in which every model declines. A fallback model can refuse too, and the final response then still carries `stop_reason: "refusal"`. Python SDK code that sends `fallbacks` therefore keeps its refusal branch.

**Batches API exclusion.** The Batches API rejects `fallbacks`. Requests submitted that way must omit the parameter.

**`BetaRefusalFallbackMiddleware`.** The client-side counterpart, registered on the SDK client. It is the route to refusal fallback on Amazon Bedrock, Vertex AI and Microsoft Foundry, where the server-side parameter is unavailable. It is also the route on Claude Platform on AWS, for which Anthropic's docs do not list the parameter.